A warehouse's job scheduler launches a nightly TypeScript task that asks Claude to summarize stock discrepancies. The scheduler hands the task its Claude API key as a function argument, and the task has to use exactly that key. The developer has been copying the value into an environment variable at startup just so the client would find it.

The Claude API TypeScript client takes a key directly through the `apiKey` option:

```typescript
import Anthropic from "@anthropic-ai/sdk";

function makeClient(key: string) {
  return new Anthropic({ apiKey: key });
}
```

In its simplest form the call is `new Anthropic({ apiKey: "your-api-key" })`. The option is meant only for cases like this one, where a specific key must be injected. Otherwise the default is `new Anthropic()`, which resolves credentials from `ANTHROPIC_API_KEY`, `ANTHROPIC_AUTH_TOKEN` or an `ant auth login` profile, and a key should not be hardcoded.